**Worked example: a JavaScript project under `srt` on Fedora**

A developer wants to reach GitHub and run Jest tests inside Anthropic Sandbox Runtime (`srt`) on Fedora.

Linux needs three packages first: the container runtime, the socket relay for proxy bridging, and the search tool for deny path detection.

```bash
dnf install bubblewrap
dnf install socat
dnf install ripgrep
npm install -g @anthropic-ai/sandbox-runtime
```

Next comes `~/.srt-settings.json`. The developer combines two recipes from the `srt` README. The network block comes from the GitHub recipe, which lists all the necessary endpoints and pairs them with `"allowWrite": ["."]`. The filesystem block comes from the recipe for specific directories, which on its own leaves `allowedDomains` empty.

```json
{
  "network": {
    "allowedDomains": [
      "github.com",
      "*.github.com",
      "lfs.github.com",
      "api.github.com"
    ],
    "deniedDomains": []
  },
  "filesystem": {
    "denyRead": ["~/.ssh"],
    "allowWrite": [".", "src/", "test/"],
    "denyWrite": [".env", "secrets/"]
  }
}
```

Under this file `~/.ssh` cannot be read, the working directory, `src/` and `test/` are writable, and `.env` and `secrets/` are closed to writes.

The tests run with one extra flag:

```bash
srt "jest --no-watchman"
```

Without it, Watchman touches files outside the sandbox and triggers permission errors. With it, Jest relies on its built-in file watcher.

Later the developer adds `srt` to the project as a library, in a dependency tree that resolves `zod` to version 4. `srt` declares the range `^3.25.0` and imports `zod/v3`, available since zod 3.25, so it continues to use the v3 API in that tree.